`BetaAnalyticsCostType` is an enumeration in the Claude platform's beta organization Analytics API with three possible values: `"code_execution"`, `"tokens"` and `"web_search"`. A related enumeration, `BetaAnalyticsGroupedCostType`, keeps all three and adds a fourth, `"session_usage"`, which the plain cost type does not have.

```
BetaAnalyticsCostType = "code_execution" or "tokens" or "web_search"
BetaAnalyticsGroupedCostType = "code_execution" or "session_usage" or "tokens" or "web_search"
```